`statusLine` is a Claude Code setting that runs your own command to render a status line below the prompt. Two other keys change what appears while Claude works. `spinnerTipsOverride` adds your own tips to the spinner rotation or replaces the built-in tips, and `spinnerVerbs` adds to or replaces the verbs shown while a turn runs. All three can be placed in any settings file: user, project, local or managed.